A developer on a recipe-recommendation backend wrote a helper that opens an identity token file and passes its contents into the Claude client by hand. The file comes from spiffe-helper, which fetches a JWT-SVID (a short-lived JWT carrying the workload's SPIFFE ID) from the Idira Secure Workload Access (SWA) Agent.

The helper is unnecessary. With Workload Identity Federation, the Anthropic Python SDK picks everything up from the environment. Once `ANTHROPIC_IDENTITY_TOKEN_FILE`, `ANTHROPIC_FEDERATION_RULE_ID`, `ANTHROPIC_ORGANIZATION_ID`, `ANTHROPIC_SERVICE_ACCOUNT_ID`, and `ANTHROPIC_WORKSPACE_ID` are set, the client takes no credential arguments:

```python
import anthropic

client = anthropic.Anthropic()

message = client.messages.create(
    model="claude-opus-5-6",
    max_tokens=1024,
    messages=[{"role": "user", "content": "Hello, Claude"}],
)
print(next(block.text for block in message.content if block.type == "text"))
```

Run the code where the workload runs. The SDK reads the JWT-SVID from the named file, and the workload calls the Claude API with the access token obtained in exchange.